**Updating, removing or defaulting to your own design system**

After adding a brand folder to Claude Desktop on third-party (3P) as a design system, a user may want Claude to use it by default, bring in newer files from the folder, or take it off the list. All three actions start from the design system's row in **Settings > Design systems**. Opening the **⋯** menu there shows **Set as your default**, **Update**, and **Remove**. These choices apply to a design system added from a folder on that computer; an organization's design systems can't be updated or removed by users.